An estate agent named Rashid is about to spend a weekend hiking. He has given his AI assistant its own email address and phone number, and he wonders whether it will answer buyers while he is away, and whether it might send something he never asked for.

Neither will happen with Inkbox, the Claude marketplace plugin that supplies that address and number. According to the Inkbox listing, the assistant acts only when the user asks it to. The listing names three things Inkbox does not do: it does not watch the inbox in the background, it does not wake the model, and it does not send anything on its own. A buyer's message therefore triggers no response. When Rashid returns, he can ask the assistant to read its inbox and reply.